Six months after copying Anthropic's On-Call Kit, an infrastructure lead notices that his team's version barely resembles the original. Playbooks have been rewritten and new ones added. A new hire asks whether they have drifted too far and ought to pull everything back in line.

They need not. The README of anthropics/oncall-kit gives the project status as "Reference code" and says: "Fork it and it becomes your team's code; your fork is expected to diverge as your playbooks grow." Divergence is the intended outcome, since the playbooks come from the team's own incident history and the repository is marked as not maintained. The team owns its fork and changes its skills through pull requests, like other code. The README names one exception worth an occasional comparison with upstream: `CLAUDE.md`, the safety rules.